**Memory store attachment option: `access: "read_only"`**

`access: "read_only"` marks a memory store as consult-only for a Claude Managed Agents session (beta) that runs in a self-hosted sandbox. The worker, which is the process on your host that downloads stores and syncs them, never uploads anything from that store's directory. The agent's `write` and `edit` tools also decline to change files in it. The setting has a limit: `bash`, and any custom tool or MCP server that you serve from the sandbox, can still modify the local files. Those modifications stay in the sandbox and never reach the store.